**Q: I made an ECDSA key for Claude Desktop SSH because of the DSA error. How do I get it onto servers where only my DSA key logs in?**

Run this command for each Linux or macOS server that you reach with the DSA key, using PowerShell if your computer runs Windows:

```powershell
cat ~/.ssh/id_ecdsa.pub | ssh -o PubkeyAcceptedKeyTypes=+ssh-dss <host> "(echo; cat) >> .ssh/authorized_keys"
```

Replace `<host>` with the **SSH host** value from the connection's settings in Claude Desktop. If the connection also has an **SSH port** value, put `-p <port>` before the host.

A Windows server is handled differently: add the line in `id_ecdsa.pub` to the account's `authorized_keys` file instead of running the command. Leave your DSA key where it is, including in your SSH agent.